**Making the sent image and the processed image identical**

Coordinate errors shrink when the file you upload to the Claude API has the same dimensions as the image Claude measures on. An upload that already fits the model's limits (2576 px and 4784 visual tokens for Claude 4.7 and later models, 1568 px and 1568 tokens otherwise) is not downscaled, so a returned point can be drawn on it directly. Scaling up is needed only for annotating the larger original. This approach, resizing before sending to the size Claude would pick, is the most dependable one.